**Recording a domain name that an organization plans to prove**

An organization can add a domain name, "example.com" for instance, with the intention of proving that it controls that name. Such a name is a different thing from the email domains the organization has. The Compliance API activity feed at `GET /v1/compliance/activities` logs the addition, puts the name in the `domain` field, and gives the record the type `claude_directory_domain_added`.